# How to set up the Claude Cookbook latency notebook

These steps prepare the Python notebook "Multi-agent teams under latency pressure and budgets", in which a lead Claude agent and its helper agents share one elapsed-time clock.

**1. Check the prerequisites.** You need Python 3.11 or newer, some API credit, and a Claude API key in `ANTHROPIC_API_KEY` or a `.env` file. You should be comfortable with `async`/`await` Python and the Messages API tool-use loop.

**2. Install and configure.**

```python
%pip install -qU anthropic python-dotenv

import os
import anthropic
from dotenv import load_dotenv

load_dotenv()
client = anthropic.AsyncAnthropic()  # reads ANTHROPIC_API_KEY
MODEL = os.environ.get("COOKBOOK_MODEL", "claude-fable-5-1")
EFFORT = os.environ.get("COOKBOOK_EFFORT", "xhigh")
USER_ID = os.environ.get("COOKBOOK_USER_ID")
MAX_HELPERS = 4
PROGRESS_EVERY = 30
```

`COOKBOOK_MODEL` applies to every agent; the approach has not been fully tested on Claude Opus 5 and earlier models. `COOKBOOK_EFFORT` accepts `low`, `medium`, `high`, `xhigh` or `max`. `COOKBOOK_USER_ID` is optional and is sent as `metadata.user_id` when present. `PROGRESS_EVERY` is the gap in seconds between printed progress lines, and `None` silences them.

**3. Estimate the spend.** A run consists of the lead and at most four helpers running at once. `MAX_HELPERS` is a cost guard and plays no part in the clock mechanism. Each helper is limited to fifteen calls and the lead to forty. Executing the whole notebook performs one short team run on `claude-fable-5-1` at effort `xhigh`, taking about a minute.

**4. Confirm rate-limit headroom.** As many as five agents hit the Claude API together. On a lower tier, the SDK's automatic retries appear as added wall-clock time instead of errors.

**5. Supply your task.** The notebook contains none, so the tools, prompts and question are yours. Its closing smoke test shows the clock reaching every agent, which you can verify in the run's log.